**Budget note: when and how Claude Enterprise usage gets paid**

For a finance team planning around Claude Enterprise, the timing of usage payments depends on how the plan was bought. Billing varies with the plan type (self-serve or sales-assisted) and with the seat type (the current single Enterprise seat or a legacy one). This note covers plans on the current seat.

| Plan | When usage is paid | How payment happens |
|---|---|---|
| Self-serve | Upfront, as credits | Payment method set in Organization settings > Billing |
| Sales-assisted | Monthly in arrears | Secure payment link in an emailed invoice |
| Purchased through AWS Marketplace | Monthly in arrears | Through AWS |

**Sales-assisted plans.** The monthly invoice reflects the organization's actual consumption in that billing period. Invoices aren't charged automatically to a saved card unless the Anthropic account manager arranges it. The billing contact receives each one by email, both the seat invoice and every monthly usage invoice, and the payment terms appear on the invoice. The account manager answers questions about usage invoices.

**AWS Marketplace purchases.** These follow the sales-assisted pattern, with charges based on consumption and no credits bought ahead of time. The difference is that the organization pays through AWS.

**Currency.** Self-serve and sales-assisted Enterprise plans are both billed in USD. An organization that currently pays for a Claude Team plan in another currency needs to contact Anthropic's Sales team to upgrade.

**Confirming the plan type.** Whoever set up the Enterprise account can say which type it is, and so can the Anthropic account manager.